**A full list first, a hard stop afterwards**

Checking whether an integration breaks Claude's thinking blocks calls for two different responses from the Claude API. While you plant a change on purpose, you want to see all the blocks it invalidated, not only the first one. While your genuine sessions run, you want an accidental change to fail the build with a 400 error. The beta setting `thinking.block_binding.prefix_mismatch_behavior` provides both: `"drop_block"` for the planted change and `"error"` for the genuine sessions. Each request needs the header `anthropic-beta: thinking-binding-controls-2026-08-01` and a model with preserved thinking, for example `claude-mythos-5-2`.